Days after a pet-boarding scheduler began tagging each kennel's Claude API requests, its usage breakdown shows a single line with no customer attached. The developer is ready to revert the change as broken.

That result is inconclusive. In the beta Usage and Cost Analytics API, a report grouped by `user_profile_id` normally has a row for each user profile (one end customer's record) with usage. When it contains only the `null` row, the report might be leaving the user profiles out. Use checks that don't rely on it:

- Send a request with a malformed ID such as `not-a-profile`, then with a real one. A `400` followed by a success means that path reads the ID.
- Open a Messages API request on the Claude Console **Logs** page and look for **User profile**.
- Count untagged requests in your own logs, which show only what was sent.
- Ask your account team.